**Case study: one customer's bucket, from first call to removal**

A platform offering Enterprise Frontier Safeguards (EFS, beta) on Claude Models on Google Cloud (Google managed) had an end customer, a logistics firm, that needed its own bucket. The platform got the full steps from its Anthropic account team and turned to the data controls API (beta), which sets a customer's key and bucket on the customer's user profile.

**Credentials.** Updating these settings takes the access token of a user or service account that has the admin role in the platform's Anthropic organization. The engineer chose a service account with that role. Had the calls returned a 404 error, the next move would have been to ask the account team.

**The 400 error.** The first attempt to set the bucket failed with a 400. Two conditions must be met beforehand: the end customer proves ownership of the Google Cloud project that holds the key or bucket, and Anthropic approves the end customer. The firm had not yet proved ownership.

**The project.** The firm mentioned that a different platform had kept EFS buckets in the same project until about three weeks earlier. A project can hold EFS buckets for only one organization, and buckets set on a profile count as belonging to the platform that set them. Because the other organization's use fell inside the last 33 days, the firm used a separate project.

**Removal.** Later, the platform removed the bucket through the API. The firm, as holder, kept it working in Google Cloud, since Anthropic still needs a replaced, removed or turned-off key or bucket for the data already stored.